Most of a session with a spreadsheet helper is light work, such as renaming columns. Then the user asks why the forecast model no longer balances. The developer wants Claude to work harder on that question without paying for such depth all session, and currently opens a fresh conversation for hard requests.

The effort parameter in the Claude API has levels that trade cost against quality, and there are two ways to change effort while a conversation is under way. A restart is therefore not the developer's only option. Both ways are described at `https://platform.claude.com/docs/en/build-with-claude/effort.md`. The same page lists the effort levels and their cost-quality tradeoffs, which helps in choosing one level for cleanup and another for the forecast. It also explains how effort interacts with thinking, a point to check if the helper uses both.